# Reference card: the Claude Design Admin permission (Enterprise plans)

**Where it applies:** the standalone Claude Design app at claude.ai/design, and nowhere else. Holding it doesn't let a person share, set as default, or delete a design system created in Claude Artifacts.

**What "Can manage" reserves**

| Action | Effect |
|---|---|
| Publish a design system | Makes it available across the organization so anyone can attach it to a project |
| Set the organization default | Chooses the design system that new projects use automatically |
| Delete a design system | Removes it from the organization permanently |

**What everyone else keeps:** creating, editing, and using any published design system. An attempt at one of the three reserved actions brings up a note directing the user to their administrator.

**Granting it**

1. Go to Organization settings > Roles, and create a custom role or edit an existing one.
2. Open the "Admin permissions" tab. Under Product admin, find Claude Design Admin and choose "Can manage."
3. Assign the role to a group. The group's users inherit the permission.
4. Change each user's role to "Custom."

All four steps belong to the procedure, so a role that is configured and assigned to a group still needs its users set to "Custom."

**What you can observe afterward:** standalone Claude Design doesn't support audit logs, so no audit log will show who published or deleted a design system there. Claude Design usage analytics do cover claude.ai/design, and only that. Designs made in conversations or in the Artifacts tab are left out of those analytics.